# Design note: basic loop or reference loop for Claude Managed Agents custom tools

A TypeScript client for Claude Managed Agents that writes its own handling of custom tools (tools whose calls the client runs and answers) can start from either of two loops.

**The basic loop** is short. It opens a single stream with `await client.beta.sessions.events.stream(session.id)`, sends the `user.message` once that stream is open, and walks through `for await (const event of stream)` with a `switch` on `event.type`. Each `agent.custom_tool_use` event is handled inline according to its `evaluated_permission`. For `"ask"`, the loop awaits a decision, sends `{ type: "user.tool_confirmation", tool_use_id: event.id, result: approved ? "allow" : "deny" }`, and runs the tool and sends a `user.custom_tool_result` only on approval.

Its limits are specific:

- Dropped streams and process restarts are not handled.
- A tool error or a failed send stops it.
- An interrupt can close a call before the tool starts, for instance during an approval prompt, and the tool still executes.

**The reference loop** covers every item on that list. It keeps each call's state from the session's own events, which lets it reconnect or restart; it also answers calls side by side and retries failed sends. The ordering differs: the `user.message` is sent before this loop starts, and the loop begins by reading the history. It requires `@anthropic-ai/sdk` 1.19.0 or later, the first version with permission policies on custom tools. A tool that was running when the process died runs again, so tools must be safe to repeat.

For a client that real users depend on, where a call can need approval or take over 325 seconds, the reference loop is the starting point.